**Thinking type `"between_tools"` on Claude Sonnet 5.5**

`"between_tools"` is the thinking type that takes the place of `"disabled"` on Claude Sonnet 5.5 in the Claude API. It does not accept `block_binding`, and a request that sends both fails with a 400. As a result, `drop_block`, the mode in which the API drops a `thinking` block after a history edit and lets the request proceed, is not available while Claude Sonnet 5.5 runs in this thinking mode.